A 60-person software company lets its engineers work on laptops that IT does not manage. Its operations head, Anika, has been emailing a Claude Code configuration file around and hoping people install it.

On Claude Enterprise, server-managed settings replace that routine and require no MDM (device management tooling). They are the right choice for organizations without device management infrastructure or with users on unmanaged devices.

An Owner or Primary Owner defines them in the admin console under Organization settings > Claude Code > Managed settings. Every Claude Code client signed in to the organization fetches them automatically at startup and polls hourly for updates. As managed settings, they cannot be overridden by user or project settings.

One limit is timing: server-managed settings only arrive after a user signs in, so they can't catch a wrong first login.